Noor maintains a wrapper library and wants to know how much code she can share between two related resources in the Claude API: the containers for credentials and the credentials themselves. In the beta Vaults API the containers are vaults, and the two resources line up closely.

Vaults and credentials both have six operations: create, list, retrieve, update, delete and archive. Vault operations sit under `/v1/vaults`, and credential operations sit under `/v1/vaults/{vault_id}/credentials`. Credentials have one more operation that vaults lack, which validates an MCP OAuth credential:

```
POST /v1/vaults/{vault_id}/credentials/{credential_id}/mcp_oauth_validate
```

That gives six operations for vaults and seven for credentials. Noor can name the same six methods on both of her classes and add a validation method to the credential class alone.